Freezing the system prompt fixed the lost reasoning in a garden-design assistant on Claude Sonnet 5.5, but it left the team asking when an improved prompt can ever reach users.

Preserved thinking on the Claude API checks each replayed `thinking` block against the `system` prompt, tools and messages that produced it, so a fresh render belongs only at three deliberate boundaries. The first is a new conversation. The second is a reset that the user invokes, such as the app's "start over" button. The third is a request after compaction that sends no thinking blocks. Everywhere else, the stored prompt is replayed unchanged.

The app should also declare each of these boundaries in its logs. A teammate who later compares two consecutive requests and finds different prompts can then see that the render was intended and won't mistake the diff for a bug.